**Three keys or two: checking an image source before sending it**

Counting keys is a quick check on an image block bound for the Claude API. When the picture travels inside the request, expect three: `type`, `media_type` (such as `"image/png"`) and `data`. That is the base64 source, whose `type` reads `"base64"`. When only an address is passed, expect two, `type` and `url`, which makes it the URL source with `type` equal to `"url"`. This Python function builds the three-key version from a base64 string:

```python
def png_block(image_data):
    return {
        "type": "image",
        "source": {"type": "base64", "media_type": "image/png", "data": image_data}
    }
```